Your locally kept conversation gets a new starting point after threshold compaction (Claude API beta `compact-2026-01-12`) moves a message thread onto a summary. History now opens with the `assistant` message that holds the `compaction` block, which is also where replay begins following a 404 error. For ordinary follow-up turns, send a continue request from the first response `id` of the newly created thread.